**Q: Is Revyl Atlas basically a spec that someone on the team writes up to say how the app is supposed to work?**

That isn't how Revyl describes it. According to Revyl's listing in the Claude marketplace, Revyl Atlas is "your team's shared record of how your software actually behaves, built from what agents and people run on real devices." The emphasis is on observed behavior: the record comes from runs on real devices, and those runs can come from agents as well as from people. The team shares that record. With the Revyl plugin connected, Claude can open the Atlas map of an app's screens and flows so you can browse what has been recorded.